A developer running an overnight research assistant for a small investment newsletter wants a guarantee that one run stops starting new work after about five dollars. A teammate suggests `task_budget` from the Messages API, but that is a different feature. `task_budget` is advisory and counted in tokens: the model uses it to pace itself within one agentic loop. A Claude Managed Agents session budget is a hard cap in dollars that the platform enforces on one session, which matches the goal. It is set when the session is created, with the amount in cents as an integer string, so `"500"` means $5. With the Python SDK's beta namespace:

```python
session = client.beta.sessions.create(
    agent=AGENT_ID,
    environment_id=ENVIRONMENT_ID,
    budget={
        "type": "limit",
        "max_list_cost": {"amount": "500", "currency": "USD"},
    },
)
```

The check runs before each model request, and the request that crosses the cap still completes.